**FSIG problem discovery and cross-institution interoperability**

The Financial Services Interest Group (FSIG) of the Model Context Protocol (MCP) community collects use cases from across institutions and documents the constraints they have in common. It shares public examples showing how existing MCP primitives and complementary implementation patterns can be combined within the current spec. FSIG also identifies reusable patterns and gaps, while avoiding prescriptions specific to one institution and protocol development that duplicates other work.